A release engineer opens the transcript of a Claude Code background helper and sees that it is waiting on a slow build. She has just learned that the target branch changed, and she wants the helper to know before the build ends.

In Claude Code v2.1.286 or later, she sends her message from the open fork or subagent transcript with `Ctrl+Enter` or `Ctrl+X Ctrl+S`. That has the viewed agent read the message before the work it's waiting on finishes. Any shell command or subagent the agent is waiting on that can move to the background moves there and keeps running, so a build that qualifies continues while the agent reads.

Two situations delay delivery. When the agent is writing a response, or waiting on work that can't move to the background, it keeps going and reads her message once that finishes.